A freelance programmer asks Claude to put meeting-minutes summaries inside `<summary></summary>` tags. She wants nothing generated after the closing tag, and she currently chops off any trailing text with her own string code.

The `stop_sequences` parameter of the Claude API handles that end of the output. A stop sequence is a string at which generation halts. In the Anthropic Python SDK, she passes the closing tag to `client.messages.create`, as the Claude Cookbook guide "Summarization with Claude" does:

```python
response = client.messages.create(
    model="claude-sonnet-5-5",
    max_tokens=8192,
    messages=[{"role": "user", "content": prompt}],
    stop_sequences=["</summary>"],
)
```

Here `prompt` holds the minutes and the instruction to wrap the entire summary in the tags. With this setting, `claude-sonnet-5-5` stops generating as soon as the summary is complete. The stop sequence also trims the closing `</summary>` tag from the returned text, so her parsing code only has to remove the opening `<summary>` tag and whatever precedes it.